Rafael mirrors Claude Code binaries for his company's Mac, Linux and Windows developers. He wants to know that the files are really Anthropic's, and he has been keeping a spreadsheet of hashes copied from colleagues' machines.

Claude Code releases already provide a better reference. Each release publishes a `manifest.json` file containing SHA256 checksums for every platform binary. The manifest is signed with an Anthropic GPG key, so verifying the signature on the manifest transitively verifies every binary it lists. Rafael checks one signature per release, then compares each binary's checksum with its entry under `platforms.<platform>.checksum`.

The release number matters. Manifest signatures are available for releases from `2.1.89` onward, as a detached `manifest.json.sig` file. Earlier releases publish checksums in `manifest.json` without a detached signature, so Rafael has no manifest signature to verify for them.